When a Claude API request includes `billing_policy`, it has to carry a beta header, because that field belongs to Linked billing and Linked billing is still in beta. Requests without the field have no such requirement. The header value to send along with `billing_policy` is:

```
user-profiles-billing-2026-10-01
```